`session.status_idle` is the event a Claude Managed Agents session emits when a tool such as bash needs approval. It carries this stop reason, and the session then waits:

```
stop_reason: { type: "requires_action", event_ids: [...] }
```

In the assistant-ui × Claude Managed Agents quickstart, the reducer that turns events into chat messages reads this event and stamps `approval: { id }` onto the tool part, which makes the Allow/Deny buttons render. No component sets a flag. Since the pending request is in the event log, the gate survives a page reload.